ClinicalTrials.gov is where trial results are posted under the publication policy of the clinical-trial-protocol skill in Anthropic's life-sciences repository. The skill says posting follows 42 CFR Part 11, if that regulation applies, and happens within 1 year of the primary completion date. The posted results include participant flow, baseline characteristics, primary and secondary outcome measures, and adverse events.